**Q: My impression is that Opus 4.7 uses more tokens when I chat back and forth with it than when I hand it one job and walk away. Is that real?**

Yes, that matches Anthropic's April 16, 2026 guidance. Anthropic says Claude Opus 4.7's token usage and behavior can differ between two kinds of deployment: autonomous, asynchronous coding agents that get a single user turn, and interactive, synchronous coding agents that get multiple user turns. In the interactive case, Opus 4.7 reasons more after user turns. According to Anthropic, that extra reasoning improves its coherence, instruction following and coding quality over long sessions, but it also tends to use more tokens.